An ambulance service's reporting tool reaches Claude through Amazon Bedrock, then passes each finished patient report to an outside e-signature service. The engineer assumes that one agreement with Anthropic will take care of the whole chain.

Anthropic's HIPAA readiness arrangement, which covers protected health information (PHI) under a Business Associate Agreement (BAA), reaches neither hop. Amazon Bedrock and Claude Models on Google Cloud (Google managed) are partner-operated platforms. The cloud provider is the data processor there, so the platform's own compliance documentation applies. Data processed by external tools or services connected to an application, such as the e-signature service, is also excluded.

For coverage from Anthropic on the model call, the engineer can look at the Claude API, Claude Platform on AWS, or Claude Models on Google Cloud (Anthropic managed), each for eligible features only. The e-signature service stays outside Anthropic's arrangement whichever platform is chosen.